**Pairing session: two developers put "Log in with Claude" on a login page**

Mira and Tomas are integrating Claude Platform OAuth. They have noted that it is a Beta Service, meaning prerelease software that can change and might not be suitable for production use.

**Tomas:** What do we have to paste in?

**Mira:** Two things. The Button CSS is a `<style>` block that belongs in the page's `<head>`. The markup is an `<a class="claude-button">` element, placed wherever the button should show.

**Tomas:** Our Content Security Policy blocks inline styles.

**Mira:** Then the `<style>` block won't do, and its rules go into our style sheet.

**Tomas:** Do I allow an Anthropic host so that the logo loads?

**Mira:** No. The `<a>` element holds the logo itself. An Anthropic address enters the policy only if the button submits a form and we have a `form-action` directive. In that case we add `https://auth.claude.com`, because our route redirects there.

**Tomas:** It renders now, but it doesn't look like the specified design inside our nav.

**Mira:** Search our CSS for something like `.nav a`. A rule of ours can override the button's styles. We rewrite the rule so that it skips elements with the `claude-button` class:

```css
.nav a:not(.claude-button) {
  color: navy;
}
```

**Tomas:** Navy is our brand color. Could we leave it on the button?

**Mira:** We can't. We choose between the light and the dark button, and we can change the size. The font, the colors and the logo's size compared with the words have to stay as specified, with the Claude logo before the words.